**A legacy parameter that blocked every model comparison**

In one measured Claude migration, no comparison could start until part of the request had been rewritten. The Claude API refused the field on each of the then-current models, a result confirmed by probing. The cause was a deliberately planted legacy thinking configuration in a dated budget-tokens shape. Cases like this are why request parameters get audited against the current API before a cost-reduction search takes measurements worth keeping.